# Walkthrough: posting a formatted comment with the Notion API

This walkthrough follows the `notion-api` skill's reference in the notion plugin of `anthropics/claude-tag-plugins`. That reference directs all requests to `https://api.notion.com/v1/` with `Authorization: Bearer ${NOTION_API_KEY}` and `Notion-Version: 2025-09-03`, and it names `https://developers.notion.com/reference` as the official docs. A request that has a body, such as creating a comment, adds `Content-Type: application/json`.

Before writing, `GET /users/me` is a useful auth sanity check, because it returns the integration's own bot user. To look up others, `GET /users` lists the workspace's people and bots (paged by `start_cursor` and `page_size`), and `GET /users/{id}` fetches a single user.

Reading what has already been said uses `GET /comments`, which lists comments on a block. The `block_id` parameter is required.

Creating a comment uses `POST /comments` and needs the "comment" capability. A body shaped `{parent:{page_id}, rich_text}` comments on a page:

```json
{
  "parent": {"page_id": "PAGE_ID"},
  "rich_text": [
    {"type": "text", "text": {"content": "Ready for review"}, "annotations": {"bold": true, "color": "green"}}
  ]
}
```

Replying to a thread uses `{discussion_id, rich_text}` instead.

Rich text in Notion is an array of objects, the format behind block content, page and database titles, and `rich_text` properties. An object pairs its `type` with a same-named payload and has optional `annotations` (bold, italic, strikethrough, underline, code, color), along with `plain_text` and `href`. Besides `text`, the types are `mention`, for a user, page, database, date or link-preview, and `equation`, as in `{"expression": "e=mc^2"}`. Valid colors are `default`, `gray`, `brown`, `orange`, `yellow`, `green`, `blue`, `purple`, `pink` and `red`, each also with a `_background` suffix.